Claude Tag read-only mode gives values written through the Claude Tag API no priority over manual changes that the mode allows. In such a conflict the later change wins, so an allowed edit in claude.ai or Slack can replace an API-set value even with the mode on. With the mode off, people can replace any Claude Tag setting and any Bundle attachment. The Claude Tag API is a beta for Claude Enterprise organizations only.